Two calendar items belong in the runbook of a subscription-billing support agent hosted on Google Kubernetes Engine (GKE): when the upgrade freeze starts and when it runs out. The agent's Claude Managed Agents (beta) sessions run in pods created by Anthropic's `cma-sandboxes` Helm chart.

The freeze comes before the install. The chart needs GKE 1.35, or 1.36.3-gke.1767000 or a later 1.36 version. Sandboxes can fail after GKE automatically upgrades the cluster to the next minor version, so set a maintenance exclusion that blocks minor version upgrades.

The exclusion is temporary. It lasts at most until the end of support for the cluster's minor version. Ahead of the date when it ends, upgrade the cluster yourself by following "Upgrading a GKE cluster" in the chart's install guide on GitHub.